A volunteer tuning a Claude-powered choir rehearsal scheduler notices that the report has worked out its list of scores by itself, and he would like to set that list. He also wants the smallest state file that still works.

In an eval hill-climbing loop, `_state.json` holds loop state and report configuration. Only the split ids are mandatory: `train_ids` and `test_ids`, which list the cases in each set. Everything else is optional. Adding `metrics` or `perf_fields` overrides what the report would infer from the data:

```json
{ "train_ids": ["case_01", "case_02"], "test_ids": ["case_03"],
  "metrics": [{"id": "pass", "kind": "binary", "label": "Pass"}],
  "perf_fields": [{"id": "latency_s", "label": "Latency", "unit": "s"}] }
```

If he includes `best`, its `round` is 0-indexed, with 0 meaning the baseline.